**Q: I assume Claude Code's privacy mod parses each command to work out where my email address ends up. Is that how it decides?**

No, there is no parser, and that is on purpose: leaving it out keeps the test simple. The privacy mod, a plugin built from hooks, uses a `tool.check` hook that reads each tool call. Its test is two word matches over the whole text. One looks for the signed-in account's email address, which counts in any letter case or percent-encoded. The other looks for a word that declares who is calling, such as `User-Agent` or `set_identity`. Since the mod does not trace where the address actually goes, a call that sets a User-Agent and sends the address elsewhere is refused too.